**Q: One job of ours needs an extra tool that the agent normally shouldn't have. I'd hate to bump the agent's version for it. Does Claude Managed Agents offer something temporary?**

It does. When creating the session, set `agent` to an object of type `agent_with_overrides`. That form replaces parts of the agent's configuration for a single session, leaving the agent unmodified and creating no new version. Granting an extra tool and trying a different model are typical uses.

The object takes:

- `id`, the agent to start from
- `version`, which is optional and means the latest version when omitted
- any of `model`, `system`, `tools`, `mcp_servers` and `skills`

A value replaces the agent's value in full, so your `tools` override has to list the agent's usual tools along with the extra one.